**Q: Why are the sample files for the Managed Agents cookbooks so tiny?**

The size is deliberate. In Anthropic's claude-cookbooks repository, the `managed_agents/example_data/` directory holds fixtures, meaning the checked-in sample inputs that the Claude Managed Agents notebooks read. Its `OVERVIEW.md` explains that they are sized to be read by a human in a couple of minutes. That keeps them small enough for you to open the files yourself and follow what the agent is reasoning about. The same document sets a lower bound too: the fixtures are meant to be large enough that there is something genuine to figure out.